PKCE (Proof Key for Code Exchange) should be used in all Zoom Apps OAuth flows, according to the Zoom plugin's security guide in the anthropics/knowledge-work-plugins repository. It prevents authorization code interception attacks. The `code_verifier` is kept in the server-side session and never leaves the server. Only the code challenge goes out, either sent to the frontend or included in the OAuth redirect URL.

```javascript
req.session.codeVerifier = verifier;
res.json({ codeChallenge: challenge, state: req.session.state });
```